Tide tables come back instantly in a sailing planner, while the wind forecast takes longer. To keep things simple, the developer appends each answer to the conversation as its own message the moment it arrives. Over a session, `claude-sonnet-5-6` asks for fewer things at once.

The history itself is the likely cause. In the Messages API, one assistant turn can hold several `tool_use` blocks, which is parallel tool use. When the matching `tool_result` blocks are split across separate user messages, that pattern "teaches" Claude to avoid parallel calls, and parallel tool use drops. Incorrect result formatting is the most common reason for missing parallel calls.

The planner should collect the tide and wind results first, then send both in one user message, each matched to its call by `tool_use_id` and placed before any text. A single message carrying all the results maintains parallel tool use.